`AskUserQuestion` and `ExitPlanMode` are Claude Code tools that require user interaction: the first asks multiple-choice questions, and the second presents a plan for approval. In non-interactive mode, started with the `-p` flag, Claude Code offers them only when the run has a permission host, meaning something that receives the prompt. An Agent SDK `canUseTool` callback is one such host, and an MCP tool passed with `--permission-prompt-tool` is another.